**The `tags` field in report rows**

`tags` (`Tags` in C# and Go) carries a row's tag values in Usage and Cost Analytics API reports by project tag, which are in beta. Unless the request groups by a tag, the field is `null` on every row: `None` in Python, `nil` in Ruby and Go, and `Optional.empty()` in Java. Values can also seem absent when code looks them up under a different spelling of the key. Read them with the tag key as it's stored, which is the spelling that rows show.